**Incremental visualization capacity with Claude**

Incremental visualization capacity is the recommended approach for an organization that uses Claude to visualize program data. It means building up the ability to produce and maintain visuals in steps rather than attempting everything at once. The first step is a single dashboard, and that dashboard covers the organization's most important program or campaign. Creating a working Excel dashboard with formulas, charts and conditional formatting requires code execution and file creation to be enabled in Claude's settings.